**Last time I built an agent I had to bolt on a third-party search service and write my own page downloader. Same story with Claude Managed Agents?**

That work is already done. Claude Managed Agents (in beta) includes web search and fetch among its built-in tools: search looks things up on the web, and fetch retrieves the content at a URL.

You can also narrow where these tools reach. An allowlist names the domains that are permitted, which suits an agent meant to read only a few vendor documentation sites. A blocklist names the domains that are excluded, which suits broad research with a handful of sites left out. Restricting domains is optional, so the tools work without either list.